# Progress Tracking in the Model Context Protocol

Some requests in the Model Context Protocol (MCP) start operations that take a long time to finish. Specification version 2026-07-28 gives these operations an optional reporting channel built on notification messages: while a request the client issued is still running, the server MAY send progress notifications that describe its status.

The client opts in one request at a time. To do so it adds a `progressToken`, an identifier of its own choosing, to the request's metadata, which lives in `params._meta`. The token lets later notifications point back to the request they describe.

Each update from the server uses the method `notifications/progress`. Its `params` carry up to four values:

- `progressToken`, the original token from the request
- `progress`, the current progress value so far
- `total`, which is optional
- `message`, which is optional

The exchange follows a fixed order. First the client sends a method request that includes a `progressToken`. The server then sends progress notifications while the operation runs. When the operation is complete, the server sends the method response, and progress notifications MUST stop after completion.

A token is a request for updates, and it places no obligation on the server to supply them. An MCP server that receives a `progressToken` MAY send no progress notifications at all, MAY send them at whatever frequency it considers appropriate, and MAY leave out `total` when it does not know the figure. A client can therefore see many updates, a few or none before the response arrives, and all three cases conform to the specification.